To place a medical device in the FDA's system, Claude is told to collect its official classification name, its class (I, II or III), its product code and its CFR regulation, written as 21 CFR XXX.XXXX. Special controls are collected too, but only for a Class II device. All of this comes from a query to the FDA Product Classification Database on the device type. The Clinical Trial Protocol skill in Anthropic's anthropics/healthcare repository calls this Step 2A.1, Device Classification.